Before trimming prompts, switching models or turning on streaming, it helps to know where an application actually spends time waiting for the Claude API. Claude Code can take that measurement through the Claude API skill. The developer enters this command in Claude Code:

```
/claude-api latency-optimize
```

Locating the waits is one of the things that `/claude-api latency-optimize` does; the same command also tests changes intended to make them shorter.